`claude --desktop` is a Claude Code command-line option, added in version 2.1.285 on September 29, 2026, that opens the Claude desktop app. Used alone, it opens the app on the current directory. Combined with `--continue` or `--resume <id>`, it opens the app on a session instead.

```
claude --desktop
claude --desktop --continue
claude --desktop --resume <id>
```